**Q: Where are bullets allowed in an asset-comps competitive map? And can a drug be broken into Efficacy / Safety / Limitations lines?**

Bullets are allowed in three places only: the "Other programs" lists, Gaps and Sources. That rule comes from the synthesis phase of the asset-comps skill in Anthropic's anthropics/life-sciences repository, the phase that writes up research findings as a competitive map for a drug. Each bullet runs to one or two sentences, and bullets are never nested.

Labelled parts are ruled out. The skill tells Claude not to split one drug's description into pieces such as "Efficacy:", "Safety:" or "Limitations:". Reformatting doesn't get around this, because the rule covers both bullets and one-line paragraphs.